The `skill/templates/tool_spec.md` template in Anthropic's single-agent-loop-kit carries a warning about example identifiers. Attached to the field for the description the agent sees, it reads: "Do not use a real id as an example here or in the inputs. The agent can quote it to a user. Describe the format instead". The warning covers two places, the tool's description and its inputs, and the substitute in both is an account of what the id looks like.